**Q: Before I add the Sankey Diagram Maker plugin to Claude, I want to know what actually comes with it. What's in it, and does any part connect to an outside host?**

Pagespool's Sankey Diagram Maker plugin has two components under "What's included" on its Claude marketplace listing. The first is Pagespool for D3, and this is the part with a named connection: it connects to `api.pagespool.com`. The second is `sankey-diagram-maker`, whose description says to use it when someone wants to see where something comes from and where it goes, as a Sankey diagram (bands as wide as their amounts) or a flow chart of amounts.